**The failed-skills note in the Claude for M365 Skills list**

The Skills list in Claude for M365 (the Claude Office add-ins deployed through third-party platforms) shows a note at the top when admin-provisioned skills from the bootstrap endpoint fail to load. Open it by selecting the + button at the bottom of the chat pane, then Skills. The note names up to three failed skills and gives the number of any others. A skill that still has a copy from an earlier load is left out. A failed skill is not replaced by a later skill in the `skills` array.